Faithful reporting is an instruction that tells Claude Fable 5 how to describe outcomes on long autonomous runs. It appears as the closing sentence of a prompt that audits progress against tool results:

```text
Report outcomes faithfully: if tests fail, say so with the output; if a step was skipped, say that; when something is done and verified, state it plainly without hedging.
```

The sentence handles three outcomes, namely failure, omission and verified completion.